Expanded agentic capabilities and a deeper partnership with Anthropic were the plans that L'Oréal reported in its Claude customer case study, at a time when it regarded agentic AI as being in early stages inside the company. The aim was to maintain its position as a Beauty Tech leader. "The rise of Agentic is starting to be built and we count on Anthropic models to put us at the forefront of Beauty Tech," said L'Oréal's Head of Agentic Platform and LAB, Thomas Menard.